Users of the Claude for Manufacturing plugin decide for themselves where a deliverable ends up. The plugin produces it in the conversation, and the user then saves or forwards it. This arrangement follows from Microsoft 365 being read-only by default, which means a skill cannot count on filing anything there. Only the Operations and Quality Register live dashboards are handled differently. The rule is laid down in the plugin's artifact style guide, `shared/artifact-style.md`.